**Custom slash commands in Claude Code: namespacing, `argument-hint` and models**

Custom slash commands in Claude Code changed in three July 2025 releases. Version 1.0.45 (July 10, 2025) restored namespacing in command names based on subdirectories, as the example below shows. Version 1.0.54 (July 19, 2025) added `argument-hint` to the frontmatter. Version 1.0.57 (July 23, 2025) added support for specifying a model in slash commands.

```text
.claude/commands/frontend/component.md  ->  /frontend:component   (not /component)
```